**Q: We use prompt caching on most of our Claude requests. Now that we're pulling in tools through the MCP connector, where would a cache breakpoint for those tools go? On the server entry?**

Put it on the toolset. The MCP connector (in beta on the Messages API) describes each remote Model Context Protocol server twice: a definition in `mcp_servers`, whose fields are `type`, `url`, `name` and `authorization_token`, and an `mcp_toolset` entry in `tools` that configures the server's tools. The toolset accepts an optional `cache_control` object, and that object sets the prompt caching cache breakpoint for that toolset. It sits at the top level of the toolset, next to `type`, `mcp_server_name`, `default_config` and `configs`. The field is not required, so a toolset without it is still valid.